**Our marketplace takes submissions from anyone. I'm assuming scan-plugins has the same GitHub token as the rest of its job. Is that so, and should I isolate it?**

Your assumption holds. The scan-plugins action from anthropics/claude-plugins-community runs as a step inside the calling job, so it shares that job's `GITHUB_TOKEN`. For repositories that accept fully untrusted submissions, its README recommends stronger isolation: run the action in a separate job with empty permissions.

```yaml
permissions: {}
```

The README adds that its example consuming workflow is "already `contents: read` only".